`predefined_agents` is an optional list of up to 20 entries in the `multiagent` configuration of a Claude Managed Agents (beta) agent. Enabled `workflows` and enabled `subagents` each accept one. An entry takes one of three forms: a string agent ID, an object `{type: "agent", id, version?}` with an optional version, or `{type: "self"}`.

```json
{
  "type": "multiagent_20261001",
  "subagents": {
    "type": "enabled",
    "predefined_agents": [
      "agent_abc123",
      { "type": "agent", "id": "agent_def456", "version": 4 },
      { "type": "self" }
    ]
  }
}
```